A wrong source, a step out of order or a plan that doesn't make sense can be caught at the start of a Claude Cowork task. As the task begins, Claude sets out its intended steps, and a quick skim lets the user check them and redirect Claude where something needs to change. The place to find that plan is Cowork's progress tab.